**A coworker said the Circleback plugin for Claude Code only looks at your most recent meeting. I sit through a lot of calls and mostly need things from weeks back, so is that true?**

No, your coworker has that wrong. According to its listing in the Claude plugin marketplace, the Circleback plugin lets you search across your entire conversational history from Claude Code. The listing gives three uses for that search. You can find relevant context from past meetings, you can review action items, and you can recall what was discussed with specific people or companies. That last use suits a heavy call schedule, since you can ask about a person or a company by name when you want to recover an older discussion.